Amara maintains services in several programming languages for a news publisher. She is adding a configuration option to the Anthropic C# SDK and has thought of a name that reads well to her. Before committing, she asks whether she is free to choose it herself.

CLAUDE.md in `anthropics/anthropic-sdk-csharp` sets a default: for anything cross-SDK, match the other SDKs. It lists environment variable and option names, header semantics, credential precedence, client-side policies and helper shapes. The non-streaming `max_tokens`/timeout guard is its example of a client-side policy, and aggregation returning the non-streaming `Message` type is its example of a helper shape. An option name is on that list, so Amara's first step is to see what the other SDKs call the same option and use that. The same default would apply if she changed which credential takes precedence.